Claude Code manages the prompt cache on every request, and there is nothing to turn on. Users can still break it and cause cost spikes, Lydia Hallie warns in her August 2026 article. The cache has to match from the very start of the request, which always goes out in one order: tool definitions, then the system prompt, then the conversation with `CLAUDE.md` at its front. A change in that prefix forces everything behind it to be prefilled, or processed as input, again. Appending a tool result at the end is the ideal case.